**Advisor models and visibility of advice**

Advisor models differ in what they expose to your application. In Claude Managed Agents (beta), the advisor is the second model that an agent consults, and with some of these models the agent gets the complete advice while your client receives only a placeholder. Migration can force the issue: a new agent model might form a valid pair only with an advisor of that kind. If any of your code reads the advice, review how consultations work before changing the agent's model or the advisor's model.